**Models in the Covered Models category**

The Covered Models category groups the Claude models that have a data retention condition attached:

- Claude Opus 5.6
- Claude Fable 5, Claude Fable 5.1 and Claude Fable 5.2
- Claude Mythos 5, Claude Mythos 5.1 and Claude Mythos 5.2

Each of them requires 30-day data retention, with one exception: an organization that qualifies to use the model with zero data retention. A Claude API organization that runs on standard data retention satisfies the 30-day condition as it stands.